`platform_agent_deployment_run_triggered` is an activity type in the Claude API's compliance activity feed, served by `GET /v1/compliance/activities`. It means that an agent deployment was run on demand on the API platform. The response object for this type is `PlatformAgentDeploymentRunTriggered`, and its required `deployment_id` string names the deployment that was run. An excerpt, with the other fields omitted:

```json
{
  "type": "platform_agent_deployment_run_triggered",
  "deployment_id": "depl_01HX..."
}
```